**Q: The `id` on the Claude Tag workspace resource, the one that begins with `slws_`, is the same ID Slack uses for the workspace, isn't it?**

They are different identifiers. On the `anthropic_beta_claude_tag_slack_workspace` resource in the Anthropic Terraform provider, the required `id` is the workspace's identifier starting with `slws_`, such as `slws_01Hq8TzW5mKc2YbX7vNd4RfJ`. Slack's own identifier is exposed separately, through the read-only `slack` attribute. That attribute contains a string named `workspace_id`, which starts with `T`, as in `T0123ABCD`. Because `slack` is read-only, you read `workspace_id` from the resource and do not set it in your configuration.